**As an admin, can I add our in-house channel to the approved list?**

*Our developers wrote a channel plugin for Claude Code. I was going to append it to Anthropic's approved list and leave the rest alone. Does it work that way?*

You can approve it, but it isn't an append. Including the plugin in your organization's own `allowedChannelPlugins` list approves it, and that list replaces the default Anthropic allowlist instead of extending it. The default is the set of channel plugins in `claude-plugins-official`, so list any of those you still want approved alongside your own.

Without a place on the allowlist, a channel from your own marketplace needs `--dangerously-load-development-channels` to run. A channel is an MCP server that pushes events into a session; the feature is in research preview, and Team and Enterprise organizations must explicitly enable it.